**How long to wait on a tool that may never finish**

If the slowest custom tool in an application takes 5 minutes, the application should be willing to wait longer than 5 minutes for it, and then end the calls that are still running. This applies once Claude has ended its turn with work outstanding, when there is no `wait` call being held. With async tools on the Claude API, setting that limit is the application's job.